# Decision guide: model and context settings in the TypeScript Agent SDK

**You need a 1M-token context window.**
In the Claude Agent SDK for TypeScript, set the `model` option in one of two ways. The first is to name a model whose default window is 1M tokens, such as `claude-opus-5-5`; sessions on that model compact near 400K tokens by default. The second is to name the `[1m]` variant of a model that has one, such as `claude-opus-4-6[1m]`.

**You need to switch on a beta feature.**
Use the `betas` option. The available betas are typed as `SdkBeta`, whose single member is `"context-1m-2025-08-07"`.

**You need the string that identifies a model.**
Each available model is described by a `ModelInfo` object, and the right field depends on the purpose:

| Purpose | Field |
| - | - |
| Identifier to pass in API calls | `value` |
| Model ID that `value` resolves to | `resolvedModel` |
| Human-readable name | `displayName` |
| Text about the model's capabilities | `description` |

`resolvedModel` matters for aliases: the `haiku` entry resolves to `claude-haiku-5-5`. The field is optional and requires Claude Code v2.1.197 or later.

**You need to know whether a model supports a feature.**
Read the optional capability fields of `ModelInfo`. `supportsEffort` says whether effort levels apply, and `supportedEffortLevels` lists the accepted ones out of `"low"`, `"medium"`, `"high"`, `"xhigh"` and `"max"`. `supportsAdaptiveThinking` covers adaptive thinking, in which Claude decides when to think and how much. `supportsFastMode` and `supportsAutoMode` cover fast mode and auto mode. Any of the five can be `undefined`.